**Q: I keep editing the same template by hand before I send it. My understanding is that Anthropic's legal plugin treats those edits as a signal to improve the template. Correct?**

Correct. In the template lifecycle of the legal-response skill (`/legal-response`) in Anthropic's Legal Productivity Plugin, the fifth stage, feedback, tracks when templates are modified during use in order to identify improvement opportunities. The sixth stage, update, revises templates when laws, policies or best practices change. Feedback therefore draws on how the team changes a template in practice, while update responds to changes in the rules and practices behind it. The skill also calls templates living documents and tells Claude to suggest updates when a user modifies a templated response.